A Zoom integration that returns `does not contain scopes:[...]`, `Access token is expired` or `Invalid access token` is showing the typical signs of a token and scope failure. So is one that a developer describes as "works for me but not for other users/accounts". All four appear as the characteristic symptoms in the Token and Scope Troubleshooting guide, part of the partner-built Zoom plugin for Claude in Anthropic's knowledge-work-plugins GitHub repository.